**Q: My understanding is that the Purview labels in the Claude Compliance API's chat file metadata are a hint and shouldn't be taken as proof of classification. Do I have that right?**

You do. The `purview_sensitivity_labels` field, part of the metadata from `GET /v1/compliance/apps/chats/files/{claude_file_id}`, reports the Microsoft Purview sensitivity labels that a file had when it was uploaded. Its values come from unsigned text inside the file itself. Because that text is unsigned, Anthropic's API reference describes the values as "a signal to alert on and not proof of how the file is classified." They suit a rule that raises an alert, but they do not establish the file's classification.